**I always thought SDK calls to Claude wait forever unless you set a limit. Is that right for Python, and what do I catch when one runs out of time?**

They don't wait forever. In the Anthropic Python SDK, a non-streaming request has a default timeout of 10 minutes. The exception raised on timeout is `APITimeoutError`, which is a subclass of `APIConnectionError`.

Timeouts are also among the failures that the SDK retries. By default, a request that times out is retried twice, for three attempts in all, so take the retries into account when you work out how long a call can hold up your code. The `timeout` option changes the 10-minute limit, and the `max_retries` option changes the number of retries.